A product manager might propose an advanced mode in which interested end customers tweak the system prompt, pick Claude's tools, or enter their own "custom instructions." In an offering meant to be non-promptable on Claude Platform, meaning its product enforces limits, none of those three controls should be handed over, optional or not. The builder is supposed to be the author of all of Claude's instructions, a guardrail called "Write every instruction yourself."